Entering credentials at the identity provider is only half of the job when a member tests a connector for an MCP server that Claude reaches through a Claude Enterprise MCP tunnel. The second half is approving access. After the member has signed in and approved, the connector should appear as connected in claude.ai. Those two member actions, followed by that status, make up a successful OAuth sign-in check. It works only from a device with access to the authorization endpoint.